**Lockfiles and package managers for Claude Code plugins**

The lockfile in a plugin's root decides which package manager Claude Code runs for the automatic dependency install.

| Lockfile | Package manager |
| :- | :- |
| `bun.lock` | Bun |
| `npm-shrinkwrap.json` or `package-lock.json` | npm |

A plugin can contain more than one of these files. Claude Code then uses the first match, checking `bun.lock` first, `npm-shrinkwrap.json` second, and `package-lock.json` last.